**Two slices that represent the same eval**

For held-out scores to mean anything when improving a Claude app, the cases read during analysis and the cases kept unread should resemble each other. The baseline run tests this: averages that differ by more than noise call for a fresh draw ahead of round 1. Failures to study, somewhere between a handful and a couple dozen, come from enlarging the read slice, and analysis can still concentrate on them. The method is a random split stratified by `tags[0]`, with baseline scores playing no role in the assignment.